**Q: Got any sample prompts for the CoCounsel Legal plugin for Claude?**

The plugin's README in Anthropic's claude-for-legal GitHub repository gives three example use cases, which build on one another:

1. "Research how California courts have treated non-compete agreements for executive employees since 2020."
2. "I asked you to research California non-competes earlier. Can you now retrieve the full report?"
3. "Follow up on that research: how does Texas law differ on executive non-competes for the same period?"

The first prompt starts a Westlaw Deep Research run on one state's law over a defined period. The second retrieves the finished report at a later time. The third extends the work to Texas as a follow-up, keeping the same topic and period without restarting the research.